**`ai-search-query-panel`**

The skill `ai-search-query-panel` designs a query panel, meaning a set of queries used for tracking. The panel it designs is versioned and reproducible. It serves to track AI answer presence, citations and traditional SERP (search engine results page) observations across search intents. Automations.app ships the skill as one of 12 independent skills in AI Search & SERP, its plugin listed on the Claude marketplace.